MCP Tunnels is an Anthropic feature that securely connects Claude to Model Context Protocol (MCP) servers running inside an organization's private network. The organization does not have to open inbound ports, and it does not have to expose its services to the internet. The feature is in private beta, and it relies on Cloudflare's Tunnel service to carry the connection.